Luis develops a tutoring app and faces a choice. For some questions he would like the model to judge for itself how much reasoning is worthwhile, and for others he wants to set the allowance himself.

The Claude platform's beta Models API reference defines a thinking type for each approach. With thinking type `adaptive`, the model decides whether and how much to think. With thinking type `enabled`, the request uses extended thinking with a `budget_tokens` value that the caller sets.

Luis matches `adaptive` to the first need and `enabled` with his own `budget_tokens` to the second. Before sending either, he checks the model's `BetaThinkingTypes` object, which has separate `adaptive` and `enabled` entries. Each entry's `supported` boolean tells him whether the model accepts that type.